"Is green really green?" asks the operations manager at a car rental company, pointing at a report on the firm's Claude Enterprise settings. Directory sync is switched off, yet the developer's report lists it among the passes.

The report groups entries from the Compliance API Security posture endpoint (`GET /v1/compliance/organizations/{organization_id}/security_posture`) by `rating`, and `passed` includes every control with an accepted risk in effect. The `status` field separates these: `failed_check_accepted_risk` marks an automatic check that fails with its risk accepted, and `attested_accepted_risk` marks a manual control attested as Accepted risk.

The `failed` rating also mixes cases. It covers controls that someone attested as Failed (`control_failed`), and failing automatic checks that have a Completed attestation in effect. The Security posture page shows that second kind as Passed, so a red row in the report may look green to an administrator.